**One analyzer subagent per round, spawned with the Task tool**

The analyzer subagent is created fresh, once per round that needs analysis, through the Claude Code Task tool during eval hill-climbing of a Claude-powered app. Transcript content lands in its context and does not pile up in the outer session that runs the loop. The outer session opens no transcripts and relies on scores alone when choosing changes, so nothing from the held-out test set can leak into a proposed edit.